**We want to stay portable across clouds. Which Claude models have data residency no matter where we deploy?**

Fourteen models support it on all three platforms that offer the feature: the Claude API, Claude Platform on AWS, and Claude Models on Google Cloud (Anthropic managed). Data residency here means choosing where inference runs with `inference_geo`.

- **Fable:** Claude Fable 5.2, Fable 5.1, Fable 5
- **Opus:** Claude Opus 5.6, Opus 5.5, Opus 5, Opus 4.8, Opus 4.7, Opus 4.6
- **Sonnet:** Claude Sonnet 5.6, Sonnet 5.5, Sonnet 5, Sonnet 4.6
- **Haiku:** Claude Haiku 5.5

No Mythos model makes this set, because Claude Platform on AWS supports none of them for data residency. The overlap applies to the Messages API; Anthropic-managed Google Cloud doesn't list Managed Agents for this feature.